**Q: If I write code against Claude for Foundation Models today, is it guaranteed to keep compiling next month?**

No such guarantee exists right now. Claude for Foundation Models, the Swift package that connects Claude to Apple's Foundation Models framework, has beta status on the Claude API. It targets the server-side language model API that Apple introduced in the OS 27 betas, and APIs might change for as long as the beta lasts. The environment around it is prerelease too: iOS 27, macOS 27, visionOS 27, watchOS 27 and Xcode 27 are all betas. Expect that your Swift code may need adjusting as the beta moves forward.